The `outputs` array of a Claude Managed Agents dream supplies the ID of the rebuilt memory store. A dream is a research-preview job that curates agent memory from past sessions. This Python SDK code takes a finished `dream`, picks the entry whose type is `memory_store`, and starts a session with that store attached as a resource:

```python
output_store_id = next(
    output.memory_store_id for output in dream.outputs if output.type == "memory_store"
)

session = client.beta.sessions.create(
    agent=agent_id,
    environment_id=environment_id,
    resources=[
        {"type": "memory_store", "memory_store_id": output_store_id},
    ],
)
```

The variables `agent_id` and `environment_id` hold the IDs of the agent and the environment.